AgentPhone connects to Claude via OAuth, a sign-in and authorization method, using the person's AgentPhone account. Its marketplace listing says the connection takes seconds and that no API key is required in Claude. Anyone without an account can create one at agentphone.ai, where sign-up is free.